A containment entry in the claude-for-manufacturing NCR (nonconformance report) contract describes the suspect parts at one location. It requires `location`, `qty`, `uom`, `checked`, `action`, `urgency` and `source_ref`, where `urgency` is `immediate`, `same_day` or `routine`. The `owner` field must be present, but its value is null, left blank for assignment. For customer locations `customer` is required too, with one entry per customer. The contract's worked example includes this entry:

```yaml
- { location: at_customer, qty: 120, uom: each, checked: true, action: "Notify Example Aerospace; request quarantine of PO-4471 receipt.", urgency: immediate, owner: null, customer: "Example Aerospace", source_ref: "netsuite:shipment/SH-30211" }
```